**`preferredDisplayMode` after the user closes the side panel**

The `preferredDisplayMode` field asks Claude, on the web and in Claude Desktop, to open an MCP App view (one rendered instance of the app's UI) in the side panel without a click. It doesn't move the view if, earlier in the same conversation, the user closed the side panel while it showed a view from your connector. The view then stays in the conversation. This case ends once the user reloads the page or opens one of your connector's views with the expand button, the icon that Claude shows above an inline view.